**Why many pushed MCP subscriptions favor HTTP/2**

A client with many active push subscriptions over HTTP/1.1 holds as many TCP connections as it has subscriptions, which is why SDKs SHOULD prefer HTTP/2 in that situation. The count grows because streams are not shared: each new subscription gets a stream of its own, cancelled when the subscription is removed. Incoming notifications reach the right subscription through `_meta["io.modelcontextprotocol/subscriptionId"]`. The request that opens each stream is `events/stream`, used by push mode in the non-normative SDK guidance of MCP SEP-3415 (Events extension, created 2026-10-05).